**Claude modified a file by running a shell command, but the change isn't in that turn's view in Claude Code's `/diff`. Where did it go?**

Look under `Current`, the working-tree view. Once Claude has edited files, both the diff panel (fullscreen rendering) and the diff dialog (classic renderer) offer per-turn views labeled `T1`, `T2`, and so on. Those turn views are built from Claude's file edits, and git isn't their data source. A change made through a shell command therefore never lands in a turn view and shows up only under `Current`. Use the `source` picker to switch back to `Current` and you'll see it.